While prototyping a trivia bot for a pub quiz night, a hobbyist scattered `print` statements around every Claude call to see in his terminal when each one ran. He wanted that visibility without maintaining the prints by hand.

OpenTelemetry tracing in the Anthropic Python SDK fits this goal. A span is a record of a traced operation, and a short setup prints each SDK span to the console. Create a `TracerProvider`, attach a `SimpleSpanProcessor` that wraps a `ConsoleSpanExporter`, and register the provider. The imports come from two modules: `TracerProvider` lives in `opentelemetry.sdk.trace`, while `ConsoleSpanExporter` and `SimpleSpanProcessor` both live in `opentelemetry.sdk.trace.export`.

```python
from opentelemetry import trace
from opentelemetry.sdk.trace import TracerProvider
from opentelemetry.sdk.trace.export import ConsoleSpanExporter, SimpleSpanProcessor

provider = TracerProvider()
provider.add_span_processor(SimpleSpanProcessor(ConsoleSpanExporter()))
trace.set_tracer_provider(provider)
```

These lines belong ahead of the first Claude API call that he wants to see printed.